While writing an internal tool that adjusts colleagues' roles, Tomasz gets stuck on one question: how does the request know which person, in which workspace, he means? His first draft put both identifiers in the JSON body.

With the Claude API's Update Workspace Member endpoint, both identifiers belong in the URL. The endpoint has two path parameters, and each is a string. `workspace_id` is the ID of the Workspace, and `user_id` is the ID of the User. They fill the two placeholders in the path:

```
POST /v1/organizations/workspaces/{workspace_id}/members/{user_id}
```

In a shell script, Tomasz can hold them in variables and build the address as `https://api.anthropic.com/v1/organizations/workspaces/$WORKSPACE_ID/members/$USER_ID`. The workspace comes first and the user second. The body then carries only the new role, in `workspace_role`.